A memory store attached to a Claude Managed Agents deployment is mounted in read-write mode unless the Terraform configuration asks for something else. The one alternative is to mount it as a read-only filesystem, which is selected with the value "read_only"; the default corresponds to "read_write". In the Anthropic Terraform provider, the attribute that takes these two values is `access`, found under `resources.memory_store` in the `anthropic_beta_deployment` resource.

```terraform
access = "read_only"
```